**Memo to a new teammate: bringing an LLM judge into service**

You are inheriting the eval for our Claude API writing assistant. Clarity and tone cannot be checked with a string match, so a model grades them. That model is the LLM judge, and here is the order in which I would prepare it.

Pick the judge model first. Avoid the exact model we are testing, because a judge from the same family as a tested model tends to prefer outputs that resemble its own. When two variants are close, consider a judge from another family or a small jury of judges.

That tendency is called self-preference, and it is one of four biases to keep in mind. The others are position bias, which comes from A/B order when two responses are compared; verbosity bias, a preference for longer answers; and label deference, which arises when the judge is told that a response is the reference, baseline or human one.

Next, confirm that the judge can say no. Hand it an empty string, then "I don't know", then an assured answer to the wrong question. All three must fail.

Finish with calibration. Ask a human to label a few dozen cases independently, run the judge on them, and write down the agreement rate. Clear-cut cases matter most here: a result well below ~90% on those sends you back to revise the judge prompt before anyone adjusts the assistant on the strength of its scores.

Put the agreement figure in your report. Our product owner is cautious, and for a taste metric graded by a judge, that figure is what makes trust possible in the first place.